Two result lists sat on Kenji's screen, one from an embedding-based search of his recipe archive and one from a word-based search. He appended the second list to the first, sorted by score, and got an order that made little sense.

Claude Academy's course Building with the Claude API explains why in its lesson on a multi-index RAG (retrieval-augmented generation) pipeline. Semantic (vector) search and BM25 lexical search use different scoring systems, so their results cannot simply be concatenated. In the course's example, the top three vector results score 0.234, 0.913 and 1.327, while the top three BM25 results score 0.184, 0.414 and 0.781. The remedy is reciprocal rank fusion (RRF), which normalizes and combines the rankings fairly. Kenji should note each chunk's rank in each list, add up `1 / (k + rank)` across the lists with a constant `k`, and sort by that total, highest first.